**Q: I review human-written code all day, but what are the typical flaws in a dynamic workflow written by a Claude Managed Agents agent?**

Four checks cover a review in Managed Agents (beta):

1. **Empty inputs:** a phase that depends on a list that can be empty.
2. **Loose definitions:** how the prompts the workflow writes for its agents define words like "passed" or "confirmed".
3. **Dropped values:** anything one phase returns that no later phase uses or checks.
4. **Leaky independence:** agents meant to judge independently whose prompts don't keep them from each other's files. A run's threads share the session's container and files.

The API doesn't return the workflow, so you have to ask the agent to print it. That costs a paid turn, and what it prints is its own copy, not a record.